Running Users, Meetings, Team Chat and Phone together in a single process, as one multi-module backend, is among the use cases listed for Zoom Rivet. So is a slash-command bot for Team Chat that is enriched with the Team Chat data API. Both appear in the high-level scenarios of `rivet-sdk`, the Rivet reference skill in the Zoom plugin for Claude, published in Anthropic's anthropics/knowledge-work-plugins repository.